**Returning to a reporting script after a break**

A developer reopens a script that was written some time ago, asks for cost per project, and gets either a `400` response or rows that seem wrong. Step one is a version check: anyone using an SDK or the `ant` command-line tool should be on the latest release before digging further. The script relies on a beta capability of the Usage and Cost Analytics API, reporting by project and project tag, which is identified by the beta header `analytics-usage-cost-2026-08-24`.